Batched content moderation with Claude replaces one API call per message with one call for a group of messages. The developer includes several pieces of user-generated content in the context of a single prompt and asks Claude to assess which of them should be moderated. Its purpose is to reduce costs. The technique comes with a condition: it is meant for situations in which real-time moderation isn't necessary. When both points hold, meaning lower cost is wanted and decisions can wait, batching is the option to consider over sending each message on its own.